Fine-grained tool streaming has one applicable endpoint for its data handling status on Claude Platform: `/v1/messages`. Both its zero data retention eligibility and its HIPAA eligibility apply to that endpoint, with restrictions on zero data retention for Covered Models. The feature itself streams a tool's input to the client as Claude generates it, skipping server-side buffering and JSON validation.